`clips.md` is the Zoom Clips API reference file in the rest-api skill of the partner-built Zoom plugin for Claude. It sits at `partner-built/zoom-plugin/skills/rest-api/references/clips.md` in the anthropics/knowledge-work-plugins GitHub repository. The file describes itself as the authoritative endpoint inventory for Clips, and it mirrors the official Zoom API Hub OpenAPI document for that product area. Its HTTP methods and paths are generated from the `paths` object of that OpenAPI document.